Bidders at an online antiques auction flood its assistant with questions as each lot closes, and then traffic drops off. The developer switched the stored catalog to the longer lifetime and was surprised that the first request got more expensive.

Writing an entry to the Claude prompt cache costs a premium over the base input price, and the premium depends on the TTL, meaning how long the entry lives:

| Marker | Write price |
|---|---:|
| `{"type": "ephemeral"}` (5 minutes) | 1.25× |
| `{"type": "ephemeral", "ttl": "1h"}` (1 hour) | 2× |

The 1-hour TTL keeps the catalog alive across gaps in bursty traffic like this. Its higher write cost is recovered only through later cache reads, so it has to be read more often than a 5-minute entry to pay off. Read prices vary by model, which affects how fast that happens.